`BetaDeletedSkillVersion` belongs to a set of four types that `client.beta.skills`, the beta Skills API namespace of the Claude SDKs, returns on releases that no longer send the `skills-2025-10-02` header, such as Go 1.68.0 and TypeScript 0.122.0. The shapes equal those of `client.skills`, but the names are beta type names:

```text
BetaSkill
BetaSkillVersion          (PHP: SkillVersion)
BetaDeletedSkill
BetaDeletedSkillVersion   (PHP: DeletedSkillVersion)
```

The PHP SDK, from 0.45.0, names the two version types without the `Beta` prefix.